A wedding-planning app's agent on Claude Haiku 4.5 often leaves a checklist item undone, and the team assumes that only a far pricier model can help.

Claude Haiku 5.5 is worth testing first. Anthropic ran an internal set of 79 scripted Claude Managed Agents tasks in eight areas, including memory, multiagent and long-context work, with five attempts per task. Claude Haiku 5.5 at `medium` effort passed 91% to 93% of attempts in three runs on October 8 and 9, 2026. Claude Haiku 4.5 passed 63% in a run on October 8.

An attempt passed only when the grader, Claude Sonnet 4.6, marked every checklist line as met, so pass rates depend on that grader. The models were also compared as served, not at equal settings. The team should replay its own planning tasks on both models and compare results.